# Worked example: watching two Kubernetes events over MCP, then shutting down

An agent runtime connects to an MCP server that offers the Events extension (SEP-3415, created 2026-10-05). It wants to react to two event types, `k8s.pod_phase_changed` and `k8s.oom_killed`.

**Subscribing.** A subscription covers one event name, so the runtime opens two. Each has its own cursor, the opaque server-defined marker that lets a client resume after a disconnect. Sharing one cursor across several names is only an open question in SEP-3415, and adopting it would be wire-breaking.

Suppose the server advertises push for the first type and webhook for the second. The runtime receives `k8s.pod_phase_changed` on an `events/stream` request over HTTP and registers a callback for `k8s.oom_killed` with `events/subscribe`.

**Auditing.** An operator asks what the agent is watching. The client owns all subscription state, so the runtime inspects its client SDK's subscription registry and finds both entries. It can also log each action that these events triggered. The extension enables this kind of governance without mandating any particular mechanism.

**Stopping the push subscription.** Over HTTP the runtime aborts the request stream. On stdio it would send `notifications/cancelled` instead. Had this subscription used poll delivery, ceasing to poll would have been enough.

**Stopping the webhook subscription.** The operator wants deliveries to end at once, so the runtime calls `events/unsubscribe`. The slower alternative is to stop refreshing and let the subscription lapse at its TTL (time to live). That alternative does not exist for a no-expiry subscription, which has to be unsubscribed explicitly.